**Can `budgetTokens` equal `maxTokens`? I'd like to give a pre-4.6 Claude model as much room to reason as possible.**

It can't. On older Claude models that take a thinking budget, meaning those before Claude 4.6, the Anthropic PHP SDK's `budgetTokens` must be strictly less than the request's `maxTokens`. There is a floor as well: the minimum budget is 1024. With `maxTokens: 16000`, a budget of 16000 is too high, 1000 is too low, and this pair of arguments is within bounds:

```php
maxTokens: 16000,
thinking: ['type' => 'enabled', 'budgetTokens' => 12000],
```

Keep that shape for older models only. It is deprecated on Claude Opus 4.6 and Sonnet 4.6, and Fable / Mythos 5/5.1/5.2, Opus 4.7+ and Sonnet 5+ answer it with a 400.